**Signed in to the right organization and still blocked**

You signed in to the organization that a conversation came from, yet Claude Code or the Claude Agent SDK still won't continue it. Check for a key or token from another organization that is still set: it can take precedence over the credential you meant to use, so clear it first. The block isn't specific to any model, and it lifts only for the originating organization's credentials. If those are out of reach, begin a fresh conversation. The symptom is the cross-organization 403 error.